# Fact check: five claims about Claude search results

Each claim below concerns search results on Claude Platform, meaning `search_result` content blocks that let Claude cite a developer's own text by its source and title.

**"Search results have zero data retention eligibility with no conditions."**
Inaccurate. The feature is eligible for zero data retention, but Covered Models are subject to restrictions. Dropping that clause overstates the eligibility.

**"Search results are excluded from HIPAA readiness."**
False. The feature's HIPAA status is eligible.

**"The data handling statuses come with a named endpoint."**
True. The zero data retention eligibility, including its Covered Models restrictions, and the HIPAA eligibility both apply to `/v1/messages` with a `search_results` source. No other applicable endpoint is listed for this feature.

**"Only some models accept `search_result` blocks."**
False. The blocks are available on every model. The restrictions for Covered Models concern zero data retention, which is a separate matter from whether a model supports the feature.

**"Every platform offers search results through the same APIs."**
False. The platforms divide into two groups, and all models are covered in both:

- The Claude API, Claude Platform on AWS and Claude Models on Google Cloud (Anthropic managed) support the feature in the Messages API and in Managed Agents.
- Amazon Bedrock, Amazon Bedrock (bedrock-runtime), Claude Models on Google Cloud (Google managed) and Microsoft Foundry list it for the Messages API only.

The Messages API is therefore the one API that carries search results on all seven platforms.